"Disable" is the option that turns off Claude-issued auth for a connector in Claude. An admin finds it by opening that connector's Managed authorization settings. After it is chosen, users connect to the service themselves. Claude-issued auth is the beta identity source of Enterprise-managed auth, available on Team and Enterprise plans, in which Claude signs current organization members in to a connector without an identity provider.